Priya runs a six-person logistics startup and wants software to take over some of the daily grind, but she worries about picking a first project where a mistake would be costly. She asks her co-founder where they should begin.

Anthropic's article "Building AI agents for startups" (November 3, 2025) addresses this choice. AI agents, as it describes them, manage business processes autonomously with human-in-the-loop oversight. Anthropic suggests starting in areas that meet two conditions: human oversight already exists there, and imperfect automation won't create major problems. The reason given is that agents can then reduce workloads immediately while humans verify the results. For Priya, that means looking for a process someone on her team already reviews, and where an occasional wrong output would be caught without serious consequences.